A developer building an inventory dashboard for a chain of bike shops has a `check_stock` tool. Claude calls it once per store, and every reply passes through the model. She wants one script to do the lookups and report only the shortages.

Programmatic tool calling on the Claude API fits: Claude writes code that calls her tool inside a code execution container. She enables it with two edits. She adds the code execution tool (version `code_execution_20260120` or later), and she sets `allowed_callers`, the field that specifies which contexts can call a tool. In the Python SDK, with `claude-opus-5-6`, the tools list is:

```python
tools = [
    {"type": "code_execution_20260120", "name": "code_execution"},
    {
        "name": "check_stock",
        "description": "Returns stock rows for one store as JSON objects.",
        "input_schema": {
            "type": "object",
            "properties": {"store": {"type": "string"}},
            "required": ["store"],
        },
        "allowed_callers": ["code_execution_20260120"],
    },
]
```

Each further tool that Claude should call from code needs the same field.